**Q: Structured outputs aren't an option for us, so we request JSON in the prompt. Won't moving Claude Sonnet 5.5 from `high` to `xhigh` effort balloon our output tokens just to get cleaner replies?**

In this setup, total output tokens stay roughly level with `high`. On tasks that take a few steps, Claude Sonnet 5.5 asked for JSON by prompt often writes its working in the response text before the JSON. At `xhigh` effort with adaptive thinking, that working shifts into the thinking, and the reply is nearly always the JSON alone.

Adaptive thinking is required here: the Claude API returns a 400 error for `between_tools`, the mode without up-front thinking, at `xhigh`. Thinking also counts toward `max_tokens`, so leave room for it.